The 1Password connector for Claude Duet works with a defined set of accounts and vaults. The account types are US 1Password Individual and Family accounts (1Password.com). Within those accounts, the connector works with logins that are kept in the user's Personal or Private vault. These conditions appear on the connector's listing in the Claude marketplace.